Flagged portcos, short for portfolio companies, can move from a valuation review into GL Reconciler in Anthropic's anthropics/financial-services repository. The routing is done by `scripts/orchestrate.py`, which acts on a `handoff_request` addressed to `gl-reconciler`. Emitting that request is the handoff step described for the Valuation Reviewer managed-agent template in `managed-agent-cookbooks/valuation-reviewer`.